For questions about who is in a Brevo audience, Claude has eight tools whose names refer to contacts, attributes, lists and segments. Three begin with the contacts prefix: `contacts_get_contacts`, `contacts_get_contact_info` and `contacts_get_contact_stats`. Three mention lists: `lists_get_lists`, `lists_get_list` and `contact_import_export_get_contacts_from_list`. The remaining two are `attributes_get_attributes` and `segments_get_segments`. All eight belong to the Brevo plugin in the Claude marketplace.